**When an orders key can read too much**

An agent in Claude Managed Agents (beta) holds a key for an orders service, and someone tricks it into running a script. Reading the orders of every customer with that key is one possible result, and sending the key to an outside host is another. Vaults, limited networking and approvals are controls for this risk, but no Managed Agents security setting narrows what the key is allowed to do. That restriction belongs in the key's permissions at the service that issued it.